**Questions to ask when a sandboxed Claude Code command reads a credential that should be hidden**

Claude Code's Bash sandbox, which restricts the shell commands Claude runs, hides locations such as `~/.aws` and `~/.gnupg` by default on macOS, Linux, and WSL2 from v2.1.341. Several conditions can undo that.

**Is the whole list off?** Disabling filesystem isolation can switch off every entry at once. On Linux and WSL2, the `CLAUDE_CODE_SUBPROCESS_ENV_SCRUB` environment variable can do so as well.

**Where was Claude Code started?** Launching it inside a hidden location can let sandboxed commands read that location.

**Was write access granted?** Giving write access to the location, for example through `--add-dir` or `filesystem.allowWrite` in user settings, can expose it to reads.

**Did the location appear late?** On Linux and WSL2, a location that is created or replaced after a command starts can be readable.

**Is this a Claude Desktop session?** Some sessions in the **Code** tab let sandboxed commands read the default-hidden locations, and setting `sandbox.credentials.preset` to `"standard"` doesn't prevent that. Since the sessions that hide them can change, configure each location you need hidden or readable explicitly, even when commands already work.

**Is the sandbox still on?** If an administrator added managed settings, Claude Code may have dropped the policy that Desktop passes to it. That can happen unless the highest-priority managed source has `parentSettingsBehavior` set to `"merge"`, and it disables the sandbox when Desktop alone had enabled it. Administrators should check when that policy applies before adding managed settings. On Windows they should also know that a new managed settings file removes users' WSL sessions until those are allowed.